**The git commands that the Receipts plugin runs**

Receipts, the Claude Code impact-report plugin, uses `git` in two steps. First it runs `git rev-parse` in each directory mentioned in the user's session history, to work out which of them are git repos. Then, in the directories that are repos, it reads `user.email` and runs `git log`. The email address serves locally to match commit authorship, and the plugin never sends it.